**Worked example: matching a lodging request to the iQuota Hotels plugin**

Suppose a traveller wants a villa for a holiday and would like to book it with the property itself. The questions below show how the Claude marketplace listing for iQuota Hotels, a plugin made by iQuota, applies to that request.

*Does the request fit the plugin?* It does. The plugin includes a component named iquota-hotels, which is meant for use when a traveller asks to find or book a place to stay. A villa is one of the three kinds of lodging that the component covers, alongside independent hotels and apartments.

*How would the search and booking happen?* The iquota-hotels component works through the iQuota tools, and the availability that it searches is described as live. The plugin's other included item, a connector called Iquota Hotels, connects to iquota.io. For the plugin as a whole, the listing names the iQuota MCP server as the route for both searching and booking.

*With whom is the booking made, and who is paid?* The listing says that bookings are made directly with the property and that the traveller pays the property. In this example, the payment goes to the villa.

*What is known about the developer?* iQuota Hotels has the developer tier Verified, a label for plugins whose developer's identity Anthropic has verified.

*Under which categories does it appear?* A traveller looking for the plugin in the Claude marketplace will see it categorized under Travel and under Trips.